**Q: Which quality levels can I pass to `attachVideo()` in the Zoom Video SDK for Web? I heard 360p is the usual pick.**

You heard correctly. The Video SDK Web reference in the partner-built Zoom plugin recommends `Video_360P` for most cases. The levels come from the `VideoQuality` enum, imported from the `@zoom/videosdk` package, which has five values numbered 0 to 4 and running from 90P to 1080P:

```javascript
import { VideoQuality } from '@zoom/videosdk';

VideoQuality.Video_90P   // 0
VideoQuality.Video_180P  // 1
VideoQuality.Video_360P  // 2
VideoQuality.Video_720P  // 3
VideoQuality.Video_1080P // 4
```

Pass one as the second argument, as in `await stream.attachVideo(userId, VideoQuality.Video_360P)`. The same numbering applies to the value that `stream.getVideoMaxQuality()` returns, so a result of 3 means 720P.